An in-house lawyer works with Claude in her department's private channel. She knows engineers use Claude elsewhere in the same workspace, and she is curious whether it is all one pool of knowledge and tools.

Claude Tag draws boundaries by channel type. It creates a distinct identity for each private channel, an identity being the set of connections and skills Claude holds there. Public channels in a workspace share a workspace-level identity.

Memory and access both respect those boundaries. What Claude learns in a private channel never appears in the wider workspace. Anthropic's example runs in both directions: Claude's identity in a legal channel can't reach code that wasn't granted there, and its identity in an engineering channel can't read legal documents that weren't granted there. What Claude learns in her private channel won't show up in the company's public ones.